Python code that lists Claude Message Batches and finds only part of them may be reading `.data`, which holds a single page of items. Getting everything requires looping over the object that the call returns. The Anthropic Python SDK then requests the remaining pages itself, a behavior called auto-pagination that holds for every `list()` method.

```python
first_page = client.messages.batches.list(limit=20)
current_page_items = first_page.data  # one page only

all_batches = [b for b in client.messages.batches.list(limit=20)]  # every page
```